Cost breakdowns and ROI calculations, recommendations grounded in how Claude Code is actually used, and an analysis of Linear tickets all appear in one generated report. Its visualizations use Mermaid and show tool usage, costs and productivity metrics. These are the contents that Kashyap Coimbatore Murali's Claude Code ROI guide, in anthropics/claude-code-monitoring-guide, attributes to reports Claude produces from the guide's prompt template.